**Troubleshooting: AWS requests fail after masking credentials in the Claude Code sandbox**

*Symptom:* after you add `mask` entries to `sandbox.credentials.envVars`, AWS calls from Claude Code's sandboxed commands stop working. Masked variables hold placeholders, so the sandbox proxy has to re-sign SigV4 requests, and it needs the variables grouped as one credential to do so. Check the following causes.

**Only the secret key is masked.** Requests then fail at AWS. Mask the variables that form the credential together.

**The variables have custom names.** Claude Code links `AWS_ACCESS_KEY_ID`, `AWS_SECRET_ACCESS_KEY` and `AWS_SESSION_TOKEN` on its own when their whole values are masked. Other names need an entry in `sandbox.credentials.awsPairs`, which is unset by default and is read only from user or managed settings. An entry has `accessKeyIdVar`, `secretAccessKeyVar` and an optional `sessionTokenVar`.

**A pair replaced the automatic link.** Naming any of the three conventional variables in a pair overrides the automatic pairing.

**A paired variable is ineligible.** Every variable named in a pair must be a whole-value `mask` entry, with no `extract` or `decode`, and no variable may fill more than one slot across all pairs.

**TLS termination is missing.** Substitution of masked values happens only through the sandbox proxy. Set `sandbox.network.tlsTerminate`, or `sandbox.credentials.allowPlaintextInject` if you are on a plain-HTTP test network.

**The failing call goes to STS or IAM.** For those two services the proxy re-signs `GetCallerIdentity` and nothing else, unless the access key ID entry's `injectHosts` list holds the host's exact name, such as `sts.us-east-1.amazonaws.com`. Be deliberate about adding it, since other calls can return credentials that the sandbox can't mask. Setting the list replaces the default, so include every other host that the key uses.